**Helm or Docker Compose for the in-network half**

Software running inside your network makes up one half of connecting private MCP servers to an agent, and either Helm or Docker Compose deploys it. This half is called the tunnel stack. The other half is management work: making the tunnel, getting its token, adding a CA certificate, and attaching the upstream MCP servers to an agent. That management work is the Claude Console side of MCP tunnels, a research preview feature of Claude Platform.